**Q: I've been assuming the Zoom Contact Center iOS SDK only defines service protocols for chat and video. Anything else?**

A: There are more than two. The Zoom plugin for Claude, a partner-built plugin in Anthropic's knowledge-work-plugins repository, lists four service protocols in the iOS reference map of its contact-center skill:

- `ZoomCCService`
- `ZoomCCChatService`
- `ZoomCCVideoService`
- `ZoomCCScheduledCallbackService`

Chat and video account for `ZoomCCChatService` and `ZoomCCVideoService`. The two you were missing are `ZoomCCService` and `ZoomCCScheduledCallbackService`. The map lists these four service protocols separately from the SDK's delegate protocols, whose names end in `Delegate`.